**We rewrote most of our system prompt but kept the same Claude model. Does our earlier effort result still apply?**

Don't assume so. An effort curve, meaning pass rate and cost at each `output_config.effort` level on the Claude API, is specific to one workload on one model. A major prompt change is one of three triggers for sweeping again; the other two are a model migration and a shift in the workload. This is the reason to keep the sample requests and the outcome check from the first sweep, stored where your report says they live. With both on hand, you can replay the sample under the new prompt and choose the level again.